Someone going through a hard moment may want a trained person to talk to, or may want a plan of their own for staying safe when suicidal thoughts or urges to self-harm arise. Claude can surface an option for each need. Talking to someone by call, text, or chat at any hour is what crisis helplines provide, and the brief personal plan is the digital safety plan. Together these make up Claude's crisis support resources, which can appear in a banner or within a reply.